A person who uses Claude with Bolta may want to see an action described, and agree to it, before something goes public, gets approved, gets turned down or becomes final. One listing in the Claude plugin marketplace on claude.com describes that behavior: Claude first lays out what is about to happen, then holds off until it receives a yes. The listing calls this "Bolta's checks in words", and the plugin it belongs to is named "Bolta for Social Media checks".